Readers of an MCP server's documentation should be able to find the related skill, learn why the two are worth using together, and get going with a quick-start guide. Anthropic advises skill authors to add a section covering those three points once the skill is already hosted on GitHub. In "The Complete Guide to Building Skills for Claude," the step is labeled "Document in your MCP repo."